Heat maps show patterns in campaign data, charts show larger trends, and dropdown menus make filtering easy. A marketer who wants these in a dashboard that Claude already built can continue the conversation and ask Claude for them, for example: "Enhance the spreadsheet by adding data visualizations (heat maps to show patterns, charts for larger trends) and dropdown menus for easy filtering."